A grant-report drafting service has finished hunting for a cheaper Claude API setup, and its founder wants to put the best number from the trials in an investor update. An eval-driven cost search takes the published figure from elsewhere: the pre-registered confirm, a set of fresh runs of the winning configuration whose pass conditions were fixed in advance. Savings and quality should both be reported as means over those fresh runs. The selection round, where the winner was picked, and the favorable end of a spread do not belong in the headline. One measured migration on a frontier-hard eval shows why. Its cheapest selection pass read 48% below the old-model baseline, while fresh-run means gave 43%, and a configuration selected at 11 of 20 later drew a 6.